Programmatic tool calling gives each tool call a window of about 4 minutes, the time that Claude's code waits for an answer in the Claude Messages API. The answer has to be one final result, not a result with `status: "running"`. For work that ends inside the window, send the result on completion. For longer work, send a final result before the window closes and state in it that the work continues. Claude can collect the output with a later tool call, such as a call to a tool that reports the work's status.